**What happens when a saved session stops resuming**

If the transcript under `~/.claude/projects/` disappears, the Claude Cookbook's scheduled reviewer (`scheduled_review.py`, Python Claude Agent SDK) can no longer resume its saved session. The resumed run fails with `subtype=error_during_execution` and exits 1. A passing connection failure during a resumed run gets the same treatment. Recovery is automatic: the following cycle performs a full cold review, meaning one with no earlier session, and builds a new baseline. In the log, a `stage=resumed` failure is followed by the line `SESSION-FILE-CLEARED: next run reviews cold`.